**Who can have Claude work in the browser**

Anyone on a paid plan can have Claude navigate web dashboards in the browser, for example to read Amplitude and Mixpanel reports through logged-in sessions and gather the figures into one summary. The capability comes as an extension that the user installs. Its name is Claude in Chrome, and access covers all paid plan users.